**`nc -z -w 3` as a pre-upgrade test of sandbox network blocks**

Run through `kubectl exec`, `nc -z -w 3` repeats the startup checks that sandboxes perform in self-hosted Claude Managed Agents on Kubernetes. Use it before upgrading an install whose `egress.mode` is `closed` or `gateway`, once for every address and port checked in that mode, such as `1.1.1.1` on 53, 80 and 443. Target a running sandbox pod where no session has run a command.

```bash
kubectl -n cma exec <pod-name> -c worker -- nc -z -w 3 <address> <port> && echo reachable
```

The word `reachable` predicts a failed startup check. Blocked addresses produce only `kubectl`'s exit code report. Errors about the pod or `nc` mean no test took place.